A QA engineer named Dele is building a mock server so that his team's tests can run offline. One test covers removing a completed bulk job from Claude, and he needs a realistic success reply to stub.

In the Claude API, a successful call to Delete a Message Batch (`DELETE /v1/messages/batches/{message_batch_id}`) returns HTTP 200 with a `DeletedMessageBatch` object. The object has three fields: `type`, `message_batch_id` and `id`. This is an example body:

```json
{
  "id": "msgbatch_013Zva2CMHLNnXjNJJKqJ2EF",
  "message_batch_id": "msgbatch_013Zva2CMHLNnXjNJJKqJ2EF",
  "type": "message_batch_deleted"
}
```

Dele can use that JSON as his fixture. His assertions should read `message_batch_id`, because `id` is deprecated and always carries the same value. To stay realistic, the mock should give this success reply only for batches that have finished processing, since those are the only ones that can be deleted.